A systems administrator at an engineering firm has been asked to get Claude onto two hundred laptops, with model requests going to the firm's own provider. He needs an order of work for his project plan.

The product is Claude Desktop on third-party (3P): the Claude Desktop app plus a configuration that points to your inference provider. Setup has five steps:

1. Review the system requirements, then check device readiness.
2. Prepare the inference provider.
3. Allow network access to the required hosts.
4. Deliver the configuration through the Enterprise Admin Console, device management (MDM), or a bootstrap server. If the provider is the Claude API, use MDM or a bootstrap server.
5. Install Claude Desktop on users' devices, then verify the deployment.

To try Claude Desktop on 3P before the rollout, he can set up a single machine.